**The Zoom plugin and its Zoom Apps SDK Debugging Guide**

The Zoom plugin is a Claude plugin for planning, building and debugging Zoom integrations. It lives in Anthropic's knowledge-work-plugins GitHub repository under `partner-built/zoom-plugin`. One of its skills, `zoom-apps-sdk`, contains a Debugging Guide at `skills/zoom-apps-sdk/troubleshooting/debugging.md`. That guide deals with three topics for developers of Zoom Apps: setting up local development, configuring the ngrok tunnel and previewing the app in a browser.